**For a contract reviewer on Claude Managed Agents with dynamic workflows, I want the built-in tools but no web search or fetching. What goes in `tools`?**

Pass one `agent_toolset_20260401` entry, set the permission policy for the toolset in `default_config`, and switch off individual tools by name in `configs`. A contract-review agent on `claude-opus-5-6` can use the `auto` permission policy with both web tools, `web_fetch` and `web_search`, disabled. In Python:

```python
tools=[{
    "type": "agent_toolset_20260401",
    "default_config": {"permission_policy": {"type": "auto"}},
    "configs": [
        {"name": "web_fetch", "enabled": False},
        {"name": "web_search", "enabled": False},
    ],
}]
```

This argument goes to the beta call `client.beta.agents.create()` together with `multiagent={"type": "multiagent_20261001", "workflows": {"type": "enabled"}}`, the setting that lets the agent start background runs that read many contracts in parallel.